# Glossary: four Claude Platform terms that appear in cost reviews

All figures come from Anthropic's tests and published prices, and they will drift as models and prices change.

**Cache duration.** The length of time that prompt caching keeps repeated context available for reuse. The default is 5 minutes, and a 1-hour option exists. The deciding variable is how often a turn arrives after a pause. With one such turn in every 10, staying on the default cost 54% more. With one in every 20, the options cost about the same. Choosing 1 hour does not affect quality, and on earlier models the cache was still warm after a pause.

**Tool search.** A way to defer tool definitions when a request has many of them attached. It saved 45% with 500 definitions, and deferring the toolset of a GitHub MCP server saved 20%. Latency is neutral. Tools that the task never needs can be deferred without any quality cost, and accuracy measured with tool search fell in the same range as accuracy without it.

**Code execution for data files.** Handling data files through code execution is a lever that improved quality while lowering spend. On a data task of 25 questions, correct answers rose from 7 to all 25, the work finished faster, and cost dropped by 92%. Prompt caching was turned off during that measurement, so read the percentage with that condition in mind.

**Fast mode.** An option that raises output speed by up to 2.5x in tokens per second. It charges twice the standard token prices and leaves quality as it is. Unlike the three entries above, it never lowers the bill, which is why it is the last lever to try. Price a request at fast mode rates when `usage.speed` is `"fast"`.